The Identity and access page in Claude for Government is where an agency's single sign-on gets connected. A tenant administrator, one of the few people who manage the agency's overall deployment, makes the connection. Directory provisioning (SCIM) is connected on the same page and is optional. All organizations in the tenant share the single sign-on connection once it is set up.